Message threads have no availability on two cloud platforms that otherwise offer Resumable Messages in beta, and Claude Models on Google Cloud (Google managed) is one of them. The absence is unconditional there: it holds for requests that enable Resumable Messages, the feature for continuing a stopped turn with a resumption token, and equally for requests that do not. The other platform with this gap is Amazon Bedrock, on both `bedrock-mantle` and `bedrock-runtime`.